**Tagging Claude in Slack to start a Claude Code session**

The Claude Code and Slack integration, introduced by Anthropic on December 8, 2025 in beta as a research preview, starts coding work from a tag. When a bug report appears or a teammate needs a code fix, a user can tag Claude in Slack. A Claude Code session is then spun up automatically, and it uses the context surrounding the tagged message.